**`parent_thread_id` and `client.beta.sessions.threads.list` (Python SDK)**

`parent_thread_id` is the thread field that separates the primary thread from child threads in a multiagent Claude Managed Agents (beta) session. It is null on the primary thread and non-null on every child. `client.beta.sessions.threads.list(session.id)` returns the session's threads, so filtering on the field picks out a child, whose stream can then be opened.

```python
child_thread = next(
    thread
    for thread in client.beta.sessions.threads.list(session.id)
    if thread.parent_thread_id is not None
)
```